**Does getting a bucket test it right now?**

Fetching a customer-owned storage bucket through the Claude Admin API reports a past outcome, not a live test. Anthropic checks buckets once a day, and the response reflects the most recent check that came to a result. The pass or fail outcome is in `status.healthy`, and the time of that check is in `status.last_checked_at`. Both come from `GET /v1/organizations/external_storage/{external_storage_id}`, sent with `anthropic-beta: efs-2026-10-01`.